**Tool-result clearing for large, re-fetchable results**

Tool-result clearing is a context-management feature of the Claude API that drops old tool results while keeping the record that each call happened. It is worth trying first when an agent's workload has large tool results that can be fetched again, and it is lossless as long as the tool is re-callable. The behavior to watch for is the agent re-reading content that was just cleared. Tune the `keep` and `trigger` settings against your own workload, and treat the recommendation as a hypothesis to test.